# Keeping the Zoom Video SDK client-side: Next.js, Nuxt 3 and Vue compared

The Zoom plugin is a partner-built Claude plugin in Anthropic's knowledge-work-plugins repository on GitHub. Its video-sdk skill includes a framework-integrations guide for the Zoom Video SDK for web, the package published as `@zoom/videosdk`. One requirement in that guide covers every framework: the SDK must run client-side. Each framework integration has to deal with this, and the guide lists a solution for each of three setups.

| Framework | Solution named in the guide |
|---|---|
| Next.js | `'use client'` or `dynamic(..., { ssr: false })` |
| Nuxt 3 | `.client.ts` plugin or `<ClientOnly>` |
| Vue SPA | No special handling needed |

**Next.js.** A developer can choose between two mechanisms. The first is the `'use client'` directive, which the guide's App Router example places at the top of the video page before importing the SDK:

```tsx
// app/video/page.tsx
'use client';

import ZoomVideo, { VideoClient, Stream, VideoQuality } from '@zoom/videosdk';
```

The second is loading the component through `dynamic(..., { ssr: false })`.

**Nuxt 3.** Two options exist here as well. The SDK can be provided from a plugin whose file name ends in `.client.ts`, such as `plugins/videosdk.client.ts` in the guide's example, or the app can use the `<ClientOnly>` component.

**Vue SPA.** A Vue single-page application is the one case in the table where the guide asks for nothing extra. It marks this setup as needing no special handling, so a Vue developer's choice depends on whether the project is a plain SPA or a Nuxt 3 app.